**Writing a guard that decides when to send `status: "running"`**

An application that uses async tools on the Claude Messages API chooses, call by call, between an ordinary result and a running result. A running result is a `tool_result` block with `status: "running"` that leaves the call open until a later result ends it. One small Python function can hold the eligibility rules. Its arguments come from the application's own bookkeeping, not from the SDK.

```python
def may_send_running_result(tool_name, custom_tools_in_request,
                            made_by_claudes_code, returns_tool_references):
    if tool_name not in custom_tools_in_request:
        return False
    if made_by_claudes_code or returns_tool_references:
        return False
    return True
```

The first test does most of the work, because only a custom tool that the request defines qualifies. It rejects:

- a tool that the request has stopped defining;
- Anthropic-schema client tools, such as bash, text editor, memory and computer use;
- server tools and the tools of the MCP connector;
- the wait tool, which Claude calls when it has nothing else to do or say until a result arrives.

The second test catches two cases in which the tool may well be custom. With programmatic tool calling, a call that Claude's code made can't be async, and that feature also has limits in combination with async tools. A call whose result has `tool_reference` blocks, as in custom tool search, is excluded too. Let that tool finish, and then answer with a single final result holding those blocks and nothing else.

If the guard keeps rejecting slow commands because they go through the bash tool, define a custom tool for those commands. A `True` from the guard only permits a running result. For a tool that returns in seconds, an ordinary result is still simpler.